**Google Cloud and source passages in Claude's answers**

*Claude on Google Cloud, Google-managed variant. Can it return source passages for document answers? Which models?*

Yes, with all models. The feature that returns supporting passages from your documents is called citations, and you use it through the Messages API. Claude Models on Google Cloud comes in two offerings, one Anthropic managed and one Google managed, and citations are available and stable in both. The model coverage is the same in each: all models. Moving from the Google-managed offering to the Anthropic-managed one, or the reverse, therefore does not change whether you can use citations. The feature is not available in Claude Managed Agents, which is a different thing from the "managed" label on these Google Cloud offerings.